**Q: I'm extending Claude Code's HIPAA sample settings with a credential file of ours. I put the path in `sandbox.filesystem.denyWrite`, so Claude can't modify it now, right?**

Not yet. `denyWrite` binds sandboxed commands, not Claude's own file edits. To cover those edits, add an `Edit` rule in `permissions.deny` for each credential path you add.

This belongs to a wider step in the HIPAA settings example from the anthropics/claude-code repository. Before deploying, you extend three places to fit your computers: the `Read` and `Edit` rules in `permissions.deny`, the `sandbox.filesystem.denyWrite` list, and `sandbox.credentials`. The things to add are your computers' other shells, their `PATH` directories, and their secrets.